A junior developer has split a project into folders, and now neither the server code nor the browser code can import the common package sitting beside them. The Canopy build plan, the specification for a JIRA-like app in Anthropic's archived `riv2025-long-horizon-coding-agent-demo` repository, flags this point as important. The root `package.json` must define workspaces so that `@canopy/shared`, the package holding the app's API contract, resolves correctly when `frontend/` and `backend/` import it.

The plan's example root file is:

```json
{
  "name": "canopy",
  "private": true,
  "workspaces": ["shared", "backend", "frontend", "infrastructure", "e2e"]
}
```

The backend and the frontend then each list the shared package among the dependencies in their own `package.json`:

```json
{ "@canopy/shared": "workspace:*" }
```

The repository's code is provided as-is for reference and receives no further fixes.